Before signing off, a physician advisor sees that a requirement for a device request was recorded as satisfied and wants to know what in the chart supports it. Under the Intake & Assessment subskill of Anthropic's Prior Authorization Review skill, that support should be written down. Claude is told not to mark a coverage policy criterion as "MET" without specific evidence, and to document the exact clinical facts behind each criterion. Each criterion gets an entry in `waypoints/assessment.json` with its own evidence list:

```json
{"criterion": "...", "status": "MET/NOT_MET/INSUFFICIENT", "evidence": [...], "notes": "...", "confidence": 0-100}
```

The advisor can read the `evidence` field beside the status. The subskill also creates `outputs/audit_justification.md`, a detailed medical necessity justification with citations and evidence.